Whether a member with custom roles can use a capability in a Claude Enterprise organization depends on four layers. Anthropic may force it on or off under the contract, an Owner or Primary Owner may toggle it for the organization, the member's custom roles may grant it, and the member may disable it in personal settings. The most restrictive of these decides the outcome. Together they form the four-level precedence chain: platform-level overrides, organization-level setting, custom role permissions, and user-level setting.